The `configs` object of the Claude Messages API computer toolset (`computer_toolset_20260801`) accepts overrides for 17 members, each under a key matching its name: `type`, `cursor_position`, `double_click`, `hold_key`, `key`, `left_click`, `left_click_drag`, `left_mouse_down`, `left_mouse_up`, `middle_click`, `mouse_move`, `right_click`, `screenshot`, `scroll`, `triple_click`, `wait` and `zoom`. All of them are enabled by default, and a member without a key keeps its defaults.